Resume Generator, the Claude Agent SDK demo in the anthropics/claude-agent-sdk-demos repository, gathers four kinds of information while researching a person: their current role, past experience, education and skills. This gathering is the second step of its process. It comes after the demo uses `WebSearch` to research the person's professional background and before it generates the script that creates the resume.